# Choosing Full Data or Balances Only for a Tres Finance Commit

A Commit is the Tres Finance run that pulls on-chain data for onboarded wallets. The `tres-data-collection-commit` skill, in the TRES Finance plugin for Claude Code, treats the choice of collection mode as its core decision and puts it to the user in Step 2 with the question "What do you want to collect?" The skill instructs Claude to ask through the `AskUserQuestion` tool when that tool is available and in plain text when it is not.

**Choose full data collection** for a first-time or complete onboarding, or when backfilling history. This mode gathers every transaction plus current balances. The cost is time, since it is the slower option, and the benefit is a complete ledger.

**Choose balances only** when a current snapshot is enough, for example just before running balance validation. This mode gathers current asset balances and skips transactions entirely, which makes it much faster.

**If the user is unsure**, the skill has Claude recommend full data collection as the default for first-time onboarding. Skipping transactions means the Tres Finance ledger stays empty even after the Commit succeeds.

The answer becomes the value of one GraphQL parameter, `balancesOnly`:

| User choice | `balancesOnly` |
|---|---|
| Full data collection | `false` |
| Balances only | `true` |

The parameter is named for the lighter mode, so a full collection is the one requested with `false`.